**Q: My Java app's Claude API calls aren't doing what I expect and I can't see anything. Is there a way to turn on logs from the SDK without changing code?**

Set an environment variable. The Anthropic Java SDK enables logging when `ANTHROPIC_LOG` is set to `info`:

```bash
export ANTHROPIC_LOG=info
```

If that output isn't enough to track the problem down, change the value to `debug`, which produces more verbose logging:

```bash
export ANTHROPIC_LOG=debug
```

Either value turns on the SDK's logging, and the difference between them is how much gets written. Because the setting lives in the environment, your client-building code stays as it is.